**Briefing for Marketing Teams: HubSpot Tools in Claude**

*What is offered.* The HubSpot integration for Claude, listed in the Claude marketplace, can analyze campaign performance across three kinds of content: emails, landing pages and blog posts. Its listing names campaign attribution, meaning tracing results back to the campaigns that produced them, as one of four uses. The other three are pre-call prep, pipeline reviews and full account visibility.

*Email and web content tools.* A tool is a named operation that the integration makes available to Claude. Four of them carry names related to marketing email and web pages:

- `manage_marketing_email`
- `get_marketing_email_analytics`
- `manage_website_page`
- `manage_landing_page`

Marketing email has a pair of tools, one named for management and one for analytics. Website pages and landing pages have separate management tools.

*Social media tools.* Four more tools are named for social media:

- `get_social_channels`
- `read_social_posts`
- `manage_social_posts`
- `get_social_post_analytics`

Reading posts, managing posts and retrieving post analytics are three distinct tools here, with a fourth named for channels.

*A point to keep straight.* The listing's sentence on campaign performance mentions emails, landing pages and blog posts. Social posts are not in that sentence, although `get_social_post_analytics` appears in the tool list. Blog posts are the reverse case: they are named in the description, while none of the listed tool names contains the word "blog."

*How the listing characterizes it.* The marketplace listing describes the HubSpot integration as permission-aware, real-time and secure.